After a reorganization at a manufacturing company, several Claude projects carry labels from the old department structure. Chen, an administrator who writes TypeScript, has the project IDs and wants a script that shows each project's current labels and then changes them.

The Anthropic TypeScript SDK exposes a Claude project's tags through the beta resource `client.beta.organization.apps.projects.tags`. It has a method for reading and a method for changing, and each takes the Claude project ID first:

```ts
const tags = client.beta.organization.apps.projects.tags;
const before = await tags.retrieve(claudeProjectID, { ...params });
const after = await tags.update(claudeProjectID, { ...params });
```

`retrieve` sends GET and `update` sends POST, both to /v1/organizations/apps/projects/{claude_project_id}/tags. Each returns `BetaProjectTags`, so Chen can print `before` and `after` with the same function.